**The "needs testing" levers**

Five levers landed in the "needs testing" group of the Claude Cookbook's Claude API latency guide (November 2, 2026). Each sped things up alone, but how they would interact was unclear. Prefetch cut task time on the baseline but slowed the first token. Bigger pages cut task time too, though it had been measured only on the baseline. On model choice, the smaller models (Haiku 5.5 and Sonnet 5.5, against Opus 5.5) wrote faster but sometimes wrote more. Lower effort was faster, with accuracy costs that varied by model. Fast mode was much faster on Opus 5.5 at twice the price.